The nf-core/rnaseq 3.22.2 test command, as given in the nextflow-development skill of Anthropic's Bio-Research plugin, is:

```bash
nextflow run nf-core/rnaseq -r 3.22.2 -profile test,docker --outdir test_rnaseq
```

It names the version with `-r 3.22.2`, uses the `test` and `docker` profiles together, and sets `test_rnaseq` as the output directory. The skill's reference expects the run to take about 15 minutes and to create `multiqc/multiqc_report.html`, the pipeline's quality control (QC) summary.